Web fetch and web search are two tools in the agent toolset of Claude Managed Agents (beta), and both should remain off unless the job needs the web. The Anthropic Rust SDK gives each its own config type. Calling `.enabled(false)` on the config and passing it to the toolset's `.add_config(...)` turns that tool off, so disabling both takes two `.add_config(...)` calls.

```rust
let toolset = BetaManagedAgentsAgentToolset20260401Params::new()
    .add_config(BetaManagedAgentsWebFetchToolConfigParams::new().enabled(false))
    .add_config(BetaManagedAgentsWebSearchToolConfigParams::new().enabled(false));
```